**Planning memo: next month's Claude API budget on a Team plan**

To: engineering
Re: fitting our Claude API workloads inside the Team plan's monthly API credits

Our Claude Team plan sends pooled API credits to the Claude Console organization linked to it. Here is what shapes the budget.

**Size of the pool.** The two Premium seats added this week don't enlarge the current credit; added seats count from the next billing month's credit. The Standard seat we removed stays on the plan until renewal, so the credit might drop after that. However many seats we hold, the pool is capped at $500 USD.

**Two calendars.** Usage paid with these credits still counts toward the organization's monthly spend cap. That cap resets on the first of every calendar month, while our credits refresh on the plan's billing cycle (monthly, if we move to an annual plan). Plan against both dates.

**What drives cost.** The main factors are which model each task uses and how often our applications run. Actions:

1. Match the model to the task instead of sending everything to one model.
2. Apply prompt caching to the long product description that repeats across support requests.
3. Send the weekly ticket-tagging run through the Message Batches API. No one waits on those results, and batches cost 50 percent less.

**Tracking.** Check spend each Monday on the Console's Cost page, `platform.claude.com/spending/cost`.